**Wall-clock and analysis allowance in a loop budget**

Wall-clock time and the analysis allowance are two items in the budget for an eval hill-climb on a Claude-powered app. Wall-clock time is measured: time a real run from start to end and scale the result, rather than estimating it. The analysis allowance is rough. It covers the turns in each round where transcripts are read and a change is proposed, and it is typically small next to the eval itself.